A frontend lead is planning to move her company's customer support portal to the newest major version of React. One page in the portal hosts video calls with agents, built on Zoom's ready-made interface, and she wants to know whether the upgrade is safe for it.

According to the Zoom plugin's pre-built video UI guide, the Zoom Video SDK UI Toolkit needs React 18 specifically, not React 17 or React 19. The guide lists this first among its common gotchas and treats React 18 as a required peer dependency, installed alongside the toolkit:

```bash
npm install @zoom/videosdk-zoom-ui-toolkit
npm install react@18 react-dom@18  # Required peer dependency
```

An upgrade to 19 would take the video page off the version that the toolkit needs, and a project still on 17 would have to move up to 18 before adopting it.